An on-call operations agent needs its built-in tools and a GitHub connection. The infrastructure lead wants the server to judge most calls, but insists on seeing every shell command herself.

One agent in Claude Managed Agents (beta) can combine permission policies. Make `auto` (server evaluation) the default on both toolsets, then override `bash` with `always_ask` (each call waits for approval). With the Python SDK and `claude-opus-5-6`:

```python
agent = client.beta.agents.create(
    name="Ops Agent",
    model="claude-opus-5-6",
    mcp_servers=[
        {"type": "url", "name": "github", "url": "https://mcp.example.com/github"},
    ],
    tools=[
        {
            "type": "agent_toolset_20260401",
            "default_config": {
                "permission_policy": {"type": "auto"},
            },
            "configs": [
                {"name": "bash", "permission_policy": {"type": "always_ask"}},
            ],
        },
        {
            "type": "mcp_toolset",
            "mcp_server_name": "github",
            "default_config": {
                "permission_policy": {"type": "auto"},
            },
        },
    ],
)
```

The `configs` entry replaces the default for `bash` alone. The server evaluates the GitHub tools and the other agent tools call by call.